# Questions About Watching a Large Workflow Run in Claude Code

*A dynamic workflow is a JavaScript script that Claude writes and a runtime executes in the background to coordinate subagents.*

**Where do I see and control a run?**
Two places work: the `/workflows` view, and the run's progress line in the task panel below the input box, which you can expand.

**My workflow covers 200 files. Why are so few agents active?**
The runtime allows up to 16 agents at a time by default in order to bound local resource use. The number is lower when fewer CPUs are available to Claude Code, as happens inside a CPU-limited container. On Claude Code v2.1.269 or later, `CLAUDE_CODE_WORKFLOW_MAX_CONCURRENT_AGENTS` accepts a value from 1 to 256 to replace the limit.

**Does stopping a run clear it from the panel at once?**
Not always. A stopped run stays listed as long as any of its agents' processes keep running. Stopping it again has Claude Code signal those processes once more.

**How do I continue afterward?**
Open the run in `/workflows` and press `p`, or, if the footer omits that key, ask Claude to relaunch with the same script. Claude Code declines to resume until the run's agents have exited. Agents that finished usually return their saved results.

**I changed nothing, yet completed agents executed again. Is my version responsible?**
It may be. Before v2.1.305, completed agents could rerun on relaunch of an unedited script if each `pipeline()` item or `parallel()` task ran more than one agent. (`pipeline()` works through a list, and `parallel()` runs a set of tasks at the same time.) Update Claude Code to end those reruns for new runs.